**Glossary: parties and artifacts in a workload authorization grant setup**

These terms describe how agents in a self-hosted Claude Managed Agents deployment get access to MCP servers.

**Workload authorization grant.** A JSON Web Token (JWT) that the deployment signs and trades at an OAuth authorization server. In return, the agent gets an access token for an MCP server.

**Operator.** The person who runs the deployment. The operator supplies the deployment's issuer URL, its key set, and the list of agents that an authorization server should recognize.

**Authorization server's administrator.** The person who configures trust in the deployment.

**MCP server's owner.** The person who publishes the MCP server's metadata and adds its token checks.

**Key set.** The keys found at the deployment's `jwks_uri`. The administrator trusts this set, along with the issuer URL, for grants. A copy that the server fetches is good for 5 minutes at most. A copy pasted in by hand has to be replaced at once with each whole new set, and that includes the copy in any registered client.

**Agent identity.** The `iss` and `agent_id` claims taken as a pair, which must match an agent on the operator's list. The `sub` claim is no substitute, because it can change. A claim that several agents share can't identify one of them either.

**MCP server metadata.** An RFC 9728 document served without a redirect at the well-known address, and also at any `resource_metadata` address that the server names in a `401` response. Its `resource` field is the URL that agents call. Its `authorization_servers` field includes the authorization server's exact issuer URL.